Webflow offers two things that its Claude Marketplace listing groups under the heading "Launch website experiences faster." The first is a set of flexible visual development tools for building, managing, and optimizing web experiences. The second is an MCP server, which lets Claude work directly in a Webflow site. The claim of faster launches is the listing's own and rests on that combination.